Preparing a newsletter roundup, a technology writer needs to credit the right people for the top projects at a recent Anthropic building contest. Anthropic's article of June 17, 2026 named the three winning teams of the Claude Opus 4.8 Build Day hackathon. First place went to Tekton, built by Holly Tang and Austin Burgess, a 3D reconstruction platform for historic buildings. Second place went to Sim Francisco, built by Tanmayi Priya Dasari and Tejas Prabhune, a digital twin of San Francisco's population seeded with US Census data. Third place went to Custom Universe, built by Jake Stevens and Mauricio Pereira, an engine that turns a phone photo into an editable 3D scene. The writer can list the teams in that order: Tekton, Sim Francisco, Custom Universe.